Sales at a small kitchenware brand are up and the owner is planning a new campaign. Still, nearly all the increase comes from one pan, recent reviews are cooler, and many interested buyers disappear at the same step before purchase.

Anthropic's growth-pulse skill, part of the Small Business plugin, lists all three signs among the connections that matter most. According to the skill, one product carrying the whole trend means growth is more fragile than the total suggests. It describes customer sentiment dropping while revenue holds as the early warning that shows up in revenue two months later.

The third sign concerns the funnel, the steps from leads in through qualified and opportunities to won. The skill says a stage where the funnel drops off sharply is usually worth more than any new campaign. Claude is told to look for such links when finding the story of the period.